**I've run enough long refactors to know something always breaks halfway. Does Claude Code just stop at the first failure, or barrel ahead without asking?**

Anthropic describes a design that does neither. For multi-hour refactors and migrations, its product page says that Claude Code "is designed to follow imports across the repo, run your tests, and keep going when something breaks, checking with you when it needs a decision." A breakage is therefore meant to be something Claude Code works through, while a choice that needs your decision is brought back to you. Read this as Anthropic's statement of what the coding product is designed to do during long-running work across a repository.